`forceLoginMethod` and `forceLoginGatewayUrl` are the two parameters used to roll out the Claude apps gateway, Anthropic's self-hosted control plane for Claude Code, to developers. An administrator configures both of them in `managed-settings.json` on client machines. With the parameters configured, clients connect to the organization's gateway on first boot. This rollout is the second getting-started step, after deploying the gateway.